Owen administers Claude Enterprise for an architecture firm. His security team says its review of the merged chat and Cowork experience will take several more weeks, and he assumes that nothing changes until he switches something on.

That assumption is wrong. Unified Claude, which combines chat and Cowork into one experience, turns on by default if admins take no action. The general availability email that Owen received gives the default-on date and the cutoff, and he should plan backward from those dates. If the security review won't be finished in time, he opens Organization settings > Capabilities and selects Keep disabled.

This planning doesn't apply to every organization. Unified Claude isn't yet available to those using zero data retention for Claude Code, the HIPAA-ready configuration, or customer-managed encryption keys.